**Questions and answers about Candid in the Claude marketplace**

*Which Claude plugin is meant for looking into nonprofits and the funders that support them?*

The Candid plugin is listed for that purpose. The Claude marketplace describes it as a plugin for researching nonprofits and funders with Candid's data, and its page is claude.com/marketplace/plugins/candid.

*Whose data does it use?*

It uses Candid's own data on nonprofits and funders. The marketplace listing describes that data as comprehensive and says the plugin brings it directly into Claude.

*What can someone do with it?*

According to the listing, a user can "search millions of organizations, discover funding opportunities, and access expert knowledge and social sector news." Someone looking for funding opportunities and someone following social sector news would both be within the uses that the listing names.

*How does a user work with it?*

The listing says that all of these tasks are done through natural conversation with Claude.

*How many tools does the Candid plugin provide, and what are they called?*

There are six. In alphabetical order they are `current_date`, `identify_locations`, `identify_mentioned_organizations`, `knowledge_resources`, `search_organizations` and `taxonomy_terms`.

*Where does a user start?*

The Candid page in the Claude marketplace has an "Add to Claude" link, and selecting it opens a new tab.